A solo developer named Tomasz has spent an evening comparing products for testing his Claude prompts and has tested nothing yet. He worries that picking the wrong setup will waste his effort.

There is no single required setup for a prompt evaluation workflow, which is a repeatable process for scoring how well a prompt performs. These workflows can be assembled in many different ways, and various open source and paid tools are available for them. What helps Tomasz first is understanding the core five-step process: draft a prompt, create an evaluation dataset, feed the prompts through Claude, feed the responses through a grader, then change the prompt and repeat. Knowing those steps, he can start small, for example with one prompt and three test questions, and scale up as his needs grow.